Friday afternoons, for a program manager called Kwame, go to writing up how the project is doing and then posting the write-up where stakeholders will read it. His team works in Jira and Confluence, and he has Claude Code available.

The Atlassian MCP plugin connects Claude Code to those Atlassian Cloud products and includes a skill for project updates:

```
/generate-status-report
```

This skill creates project updates and publishes them, which are the two steps Kwame has been doing by hand. He begins by connecting his Atlassian Cloud account. The plugin also takes natural language commands, and its Claude marketplace listing gives an example close to his weekly routine: "Generate a weekly status report for the Engineering project and publish to Confluence".